**`thinking.type`: each value has its own depth control**

`thinking.type` selects the thinking mode of a Claude API request, and the mode determines where depth is set. The value `"enabled"` means extended thinking, which takes a fixed allowance from `budget_tokens`. The value `"adaptive"` means adaptive thinking, which has no budget and reads its depth from `output_config.effort`. Moving off extended thinking swaps the first pair for the second. These are the Python arguments for a model that accepts both modes, such as Claude Sonnet 4.6, where extended thinking is deprecated:

```python
# Extended thinking
thinking={"type": "enabled", "budget_tokens": 10000},

# Adaptive thinking
thinking={"type": "adaptive"},
output_config={"effort": "high"},
```